**Project-level Agent Skills in a sandbox**

Project-level skills are Agent Skills specific to one project or repository, and for a cloud-hosted or sandboxed agent they are often the easiest scope to discover. Although such an agent cannot reach the user's local filesystem, these skills travel with the code. If the agent operates on a cloned repository, even one inside a sandbox, it can find them by scanning the repository's directory tree.